A developer choosing a Sonnet model on Claude Platform should know which one is current and which one is older but still served. The current Sonnet model is Claude Sonnet 5.6. The older one that remains available as a legacy model, listed with the status "Active (legacy)", is Claude Sonnet 4.6, and Anthropic suggests that its users consider a move to Claude Sonnet 5.6.